**Declaring incompatibilities and security impact in an MCP proposal**

A Model Context Protocol (MCP) Specification Enhancement Proposal (SEP) with no security impact still has to say so outright, which it does under Security Implications. A SEP that brings in an incompatibility has a further obligation: it describes how severe the incompatibility is and what path exists for migrating. That description goes in the Backward Compatibility section, which cannot be left out of any SEP that introduces one.